The `k12-lesson-plan-creation` skill lists seven Learning Commons Knowledge Graph tools as available for mathematics:

- `find_standard_statement`
- `find_standards_progression_from_standard`
- `find_misconceptions_for_standard`
- `find_learning_components_from_standard`
- `list_standards_for_mathematical_practice`
- `find_curriculum_lessons`
- `find_materials_for_lesson`

Calls to the graph are made before drafting begins. What they find reaches the chat in one place only, the draft's one-line standard read-back, and Claude is told never to present it as a results summary.